The hemoglobin exercise in AI Fluency for Scientists (beta), a Claude Academy course, supplies a prompt to send to Claude along with a 3D structure file and notes on beta chain variants. Its main request reads:

```
Bring them together. Read the note on each variant, group the variants by the effect it describes, and show them on a 3D structure that I can rotate and click. Then tell me what pattern appears that I couldn't see in either dataset alone.
```